Three installs share a certificate authority (CA) on one Claude Enterprise MCP tunnel, and all three begin failing requests at the same moment. That is the expected effect of an Owner revoking the CA: no install that still relies on it keeps working. Requests return after you replace the CA, or after an Owner adds it back, an option that is closed whenever its key could be exposed. Expect this outage before any CA revocation.